Claude Opus 5.6, a model for long-running agentic coding and knowledge work, has the same advisor options as Claude Opus 5.5, Claude Opus 5, Claude Fable 5 and Claude Mythos 5. In the beta advisor tool, the executor performs the task and the advisor gives it strategic guidance. Each of these five executors accepts nine advisors: `claude-mythos-5-2`, `claude-fable-5-2`, `claude-mythos-5-1`, `claude-fable-5-1`, `claude-mythos-5`, `claude-fable-5`, `claude-opus-5-6`, `claude-opus-5-5` and `claude-opus-5`.